A logistics analyst's team reaches Claude through Claude Models on Google Cloud (Anthropic managed) to power a parcel-sorting dashboard. Their Google Cloud KMS key is ready, but the engineer sees setup paths only for Claude Platform and Claude Enterprise and can't tell which one is his.

The Claude Platform path is his. Claude Models on Google Cloud (Anthropic managed) has no procedure of its own for adding and attaching a customer-managed encryption key (CMEK).

Two details of access differ. He needs the `roles/claude.admin` IAM role in place of Organization Admin, and he opens the Claude Console from Google Cloud. From there he goes to **Encryption keys** on the Data retention page, clicks **Add key**, enters the key's full resource name, clicks **Verify**, and attaches the key to a workspace. Attaching is permanent, and Anthropic can't recover the protected data if the key is deleted.